Task 2 (Financial Modeling) of the initiating-coverage skill in Anthropic's anthropics/financial-services repository tells Claude to save the finished Excel financial model under a fixed naming convention, with placeholders for the company and the date:

`[Company]_Financial_Model_[Date].xlsx`

The illustrative example given for the convention is `Tesla_Financial_Model_2024-10-27.xlsx`.